**Giving Claude its own key to a tool from Slack**

To let Claude act in a tool from Slack channels, an Owner or Claude Tag Admin supplies a credential from an account made for the agent. At claude.ai/admin-settings/claude-tag, the **Claude's access** area (visible once **Enable Claude Tag in Slack** is on) has a **Claude's connectors** tab with an **Add** button. Choose the service, or **Custom connector** at the end of the list if it's missing; a **Connected** label marks services already holding a credential. Paste the credential, confirm the hosts under **Allowed websites** on **Advanced**, and finish with **Connect**. The result is a Claude Tag connector.